On WSL there is no `/dev/snd` device, so the ALSA backend that comes with a plain `sox` install can't capture any audio for Claude Code voice dictation. Audio under WSLg travels through PulseAudio, which means SoX needs the `libsox-fmt-pulse` package alongside it. One command installs both:

```
sudo apt install sox libsox-fmt-pulse
```

Run it when Claude Code prints `Voice mode could not find a working audio recorder in WSL`.